**I tweaked my prompt to get more simultaneous tool calls from Claude. How can I prove it worked instead of eyeballing logs? Python SDK.**

Compute the average number of tool calls among responses that called a tool. Save each Message object that `client.messages.create` returns, filter to those with a `tool_use` block, and divide:

```python
messages = []  # Message objects from client.messages.create

tool_call_messages = [
    msg for msg in messages if any(block.type == "tool_use" for block in msg.content)
]
total_tool_calls = sum(
    len([block for block in msg.content if block.type == "tool_use"])
    for msg in tool_call_messages
)
avg_tools_per_message = (
    total_tool_calls / len(tool_call_messages) if tool_call_messages else 0.0
)
print(f"Average tools per message: {avg_tools_per_message}")
```

Parallel tool use is working when the average exceeds 1.0. Exactly 1.0 means every tool-calling response held one call, and the `else 0.0` branch covers runs with no tool calls. Run it before and after the prompt change.